**Q: Curious about the plumbing. When Claude Tag calls Jira or Confluence for us, how does our Atlassian API token get attached to the request? Is it added inside the sandbox?**

It's added outside the sandbox. For Claude Tag's Jira & Confluence connector, a component called the Agent Proxy injects the Atlassian credential at the network boundary.

That credential is what an admin enters in the connect form for the **Jira & Confluence** entry: the dedicated Atlassian account's email address and its API token. The form also takes your site's hostname, such as `your-domain.atlassian.net`, and Claude sends the token only to that site. The resulting calls appear under the dedicated account in Atlassian's audit log.